**Q: I've written my first slash command for Claude Code and I'm not sure where to begin checking it. Is there a recommended order?**

The testing-strategies reference in the command-development skill, part of the plugin-dev plugin in Anthropic's claude-plugins-official repository, arranges slash command testing into numbered levels. The first four are:

1. Level 1, syntax and structure validation, looks at the command file itself.
2. Level 2, frontmatter field validation, looks at the values in the YAML block at the top of the file.
3. Level 3, manual command invocation, runs the command inside Claude Code.
4. Level 4, argument testing, tries the command with different inputs.

Later levels move on to file references, bash execution and integration with other plugin components.